Raj is a Primary Owner in his city's Claude for Government tenant. He selected **Email me a sign-in link** on the web portal's sign-in page, saw **Check your email**, and has been refreshing an empty inbox since. That page proves nothing about delivery, because it appears whether or not a link is sent.

Two conditions decide who can get the single-use link. While the tenant has no verified domain, links go only to tenant administrators, so a Primary Owner who isn't one can't get a link yet. After the tenant has a verified domain, the request must use an address on one of the tenant's verified domains. Raj realizes that he typed an address from a partner organization, so he tries again with one on his city's verified domain.